**We've stopped using one of the identity providers registered with Claude Platform. How can I find it and archive it in Python?**

Registered OIDC identity providers are called federation issuers in Workload Identity Federation (WIF), and the Python SDK manages them through the Admin API at `client.organization.federation.issuers`. List them to find the `fdis_` ID you want, then hand that ID to `archive`. The call returns the issuer object, where you can read `archived_at`.

```python
client = anthropic.Anthropic()

issuers = client.organization.federation.issuers.list(limit=20)

for issuer in issuers:
    print(f"{issuer.id}: {issuer.name}")

issuer = client.organization.federation.issuers.archive(
    "fdis_01ABCDEFabcdef0123456789XY"
)

print(f"archived_at: {issuer.archived_at}")
```

Both calls require an OAuth bearer token carrying the `org:admin` scope, and an Admin API key won't be accepted.